A paid latency lever may be skipped in a measured, eval-based search on a Claude API workload because it costs too much per task. Its row in the options table, which lists every lever examined, then shows the price. If the user never named a limit and the default one applied, the row adds that no extra cost was agreed. Such a row has the status "not tried", with "above your cost limit" as its reason.